# A Note to a New Teammate on Toggling Changes in a Claude API Latency Search

You are taking over our measured latency search, which weighs many latency changes for a Claude API workload on the eval. The results are chosen, and your job is the check that tests what each one carries.

Build two lists for each result. The removal list has every kept change, meaning each change that did its job when measured. Put caching on it. Then compare the result with the baseline, our current setup, on model, effort, thinking and fast mode. Any of those that differs is a kept change too, and you remove it by setting it back to the baseline's value.

The addition list has the changes that were left out of the combinations and those that have not yet met the eval. Each item on either list is toggled once, in the same passes as the result.

Expect the result to change under you. When a removal shifts nothing measurable on what that change targets, drop the change, because a result with fewer changes is the better one. When an addition helps, take it in and repeat the check once on the new result.

Do all of this toggling in the test runner or behind a flag, which is where settings live for the whole search. Edits come later and only for the result that is chosen. They stay uncommitted and are made one change at a time, or as a patch file each if the user is away. A commit waits for the user's word. You can offer to commit the report and the timing code, with "don't commit" among the options.